A thorough developer at a camera-rental shop fills in every field he can think of while pointing a Helm deployment at the shop's own registry. The images, which let Claude reach the reservation tool, are unmodified copies made with `crane copy`.

For plain copies of the Claude Enterprise MCP tunnel stack images, fewer fields are correct. He should set only `repository`, so that the digests in the chart apply:

```yaml
gateway:
  image:
    repository: registry.example.com/tunnels/proxy
tunnel:
  client:
    image:
      repository: registry.example.com/tunnels/client
```

The addresses are placeholders for the shop's own. These lines merge under the existing keys in `values.yaml`, because Helm keeps only the last block of a repeated key and gives no warning. A `digest` value belongs beside `repository` only for images that you built for a forward proxy. The pull Secret goes under `imagePullSecrets` either way.